**Waiting for the slowest piece only**

An agent that answers three unrelated questions one turn at a time pays for each call in sequence. If the questions do not depend on one another, they can go out to the Claude API simultaneously as separate requests, and the task is then held up only by whichever finishes last. Each of those parallel requests is a subagent, and its answer returns to the main agent. The speedup applies to work that divides into independent parts.